**How does the regulatory-legal plugin decide whether I can handle an issue myself or should bring in someone senior?**

It relies on an answer you give during setup. The `/regulatory-legal:cold-start-interview` skill in Anthropic's claude-for-legal repository asks, in plain English, who a finding goes to when a review turns up something that needs more senior sign-off. Its examples are a policy gap that needs a company decision, a comment letter that takes a position on behalf of the company, a material regulatory change that rewrites practice, and a decision above your authority. You can give a name or a role, such as the GC, the CCO or your boss, or say "I decide myself." According to the skill, that answer is how the plugin knows when to say "you can handle this" versus "loop in [X]."